The exit-code contract of the `spawn-runner` hook tells Claude Code self-hosted environments (public beta on Team and Enterprise plans) how a spawn request ended. Exit 0 means the workload was submitted. Exit 1, or still running when `--hook-timeout` ends, is a retryable failure: the session backs off and is re-offered, and 10 failed requests in a row block it. Exit 2 or higher is non-retryable. A blocked session can't spawn again until a user sends it a new message or an Owner selects **Retry** in the environment's **Activity** tab. Pre-warming requests have no session to fail, so their non-zero exits are only logged locally.